**Q: Our TRES account has a pile of outside wallets we've transacted with and never named. Can the TRES Finance plugin for Claude Code help me turn those into a contacts list, or do I have to dig them out by hand?**

The plugin has a skill for exactly this, `tres-export-3rd-party-contacts`. It pulls all 3rd-party addresses, meaning addresses your organization does not own, out of a TRES Finance environment and exports them as an XLSX workbook you can use to build your contacts list.

The work is split between Claude and you. Claude extracts the unidentified addresses, removes duplicates and enriches them with activity data. Your part is labelling them, which means deciding who each address belongs to and giving it a name.